**Q: Could someone explain `between_tools`? I saw it in a colleague's Claude Sonnet 5.5 config and can't tell what it does or what limits it has.**

On the Claude API, it is how Claude Sonnet 5.5 runs with thinking off, since that model returns a 400 for `{type: "disabled"}`. The model does not think before responding, though the short updates it writes between tool calls arrive as thinking blocks.

```json
{
  "model": "claude-sonnet-5-5",
  "thinking": {"type": "between_tools"},
  "output_config": {"effort": "high"}
}
```

Effort must be `high` or below, and `xhigh` or `max` returns a 400. Placing `display`, `budget_tokens` or `block_binding` beside it fails too, as does a per-message effort change. Any other model answers with 400 `"thinking.type.between_tools" is not supported for this model.`